When a specification is written in Confluence and the resulting work needs to be organized in Jira, the spec has to be turned into a structured backlog. The Atlassian MCP plugin for Claude Code, listed in the Claude marketplace, includes a skill that performs this conversion from Confluence spec to Jira backlog:

```
/spec-to-backlog
```